**Q: Is there something like an on-error and an on-done callback for asynchronous Claude streams in the Java SDK?**

One callback covers both. In the Anthropic Java SDK, give `subscribe()` an `AsyncStreamResponse.Handler` and override two methods. `onNext(RawMessageStreamEvent chunk)` receives each chunk. `onComplete(Optional<Throwable> error)` runs at the end: the `Optional` holds a value if the stream failed and is empty if it finished normally.

```java
client.async().messages().createStreaming(params).subscribe(new AsyncStreamResponse.Handler<>() {
    @Override
    public void onNext(RawMessageStreamEvent chunk) {
        IO.println(chunk);
    }

    @Override
    public void onComplete(Optional<Throwable> error) {
        if (error.isPresent()) {
            throw new RuntimeException(error.get());
        } else {
            IO.println("Stream finished");
        }
    }
});
```

`params` is the request's `MessageCreateParams`. Before JDK 25, print with `System.out.println` instead of `IO.println`.